**The `--scan` flag of `prefix_diff.py`**

In the Claude API's preserved thinking migration workflow, `--scan` points the script at a repository and prints `file:line` leads, grouped by cause.

```text
python3 shared/preserved-thinking-migration/prefix_diff.py --scan path/to/repo
```

Its causes are timestamps and environment reads in prompt builders, slicing of the messages array, tool lists mutated after session start, an opening message rebuilt from state, tool results trimmed later, reminder tags stripped by regex, filtered thinking blocks, round trips through the app's message model, media caps and URL re-signing. Such code can alter the earlier conversation that a `thinking` block's `signature` must match on preserved thinking models such as Claude Fable 5.2.